**Why `/reload-plugins` reported `0 skills` on older Claude Code versions**

Amara builds a plugin for her mobile team and defines its skills in `SKILL.md` files. A teammate running an older Claude Code release reloads plugins and sends her a screenshot that shows `0 skills`. Amara starts hunting for a packaging mistake.

She should ask for the teammate's version first. Before Claude Code v2.1.246, the skills count in the `/reload-plugins` summary included only a plugin's `commands/` entries. A reload on those versions could load the plugin's `SKILL.md` skills and still report `0 skills`, so that number alone doesn't prove the skills are missing.

The teammate can check more directly: type `/` at the Claude Code prompt to look for the skills, or run `/plugin`, open **Installed**, and view the plugin's details pane, which lists what the plugin contains.